**Memory that syncs periodically instead of being mounted live**

Moving an agent with memory from Anthropic's container to your own changes how the files get there. Claude Managed Agents (beta) gives `cloud` sessions a live FUSE mount, set up by Anthropic at `/mnt/memory/<name>/`. A self-hosted session works on a download: each attached `memory_store` is fetched to `/mnt/memory/<store-name>/` and synced at intervals. The component responsible is the SDK's `EnvironmentWorker`, so such a session must be served from Python, TypeScript or Go. This path is closed for self-hosted environments on Claude Platform on AWS and Claude Models on Google Cloud (Anthropic managed).